**Common fields: `actor`, `type`, `id`, `created_at`, `organization_id`, `organization_uuid`**

`actor`, `type`, `id`, `created_at`, `organization_id` and `organization_uuid` are shared by the plugin update, prepaid auto-recharge, usage credit auto-reload, primary owner transfer and Claude project activities that the Claude Compliance API returns from `GET /v1/compliance/activities`. `actor` is an `APIActor`, a `UserActor`, an `UnauthenticatedUserActor` or one of 9 more actor types. `type`, `id` and `created_at` are optional strings. `organization_id` and `organization_uuid` are optional strings that may also be null.